Retrieving contract information inside Claude is handled by a group of tools whose names say what each one gets. The group includes `get_contract_list`, `get_contract_details`, `get_contract_content`, `get_contract_status` and `get_contract_types`. It also has `get_contract_versions`, `get_contract_activity_log`, `get_contract_approvals`, `get_contract_download_link`, `get_contract_key_pointers` and `get_related_contracts`. These eleven tools come with the SpotDraft plugin in the Claude marketplace, which connects Claude to a SpotDraft workspace.